Suggestions based on a person's own Claude activity appear in the monthly recap as one or two cards under "2 things to try" or "One thing to try." Each card has an action button, for example "Connect this tool" or "Copy a prompt." Habits that already work get brief check-marked notes under "Where you're working well with Claude." Both lists belong to the "Expanding your skills" section, and either one may be missing from a given recap. Memory must be on, and the plan must be Free, Pro, Max, or Ultra.